A car-rental company's organization manages its own encryption keys on Claude Platform. Its damage-report bot has never checked the shape of Claude's replies, because on Claude Opus 5.5 the API held them to a schema. Now the bot is moving to Claude Fable 5.2.

In an organization with customer-managed encryption keys (CMEK), structured outputs aren't available for Claude Fable 5.2 or Claude Mythos 5.2. That covers both strict tool use (`strict: true` on a tool) and JSON outputs (`output_config.format`). Remove both settings from the requests being moved. Forcing a tool isn't a substitute, since `{type: "any"}` and `{type: "tool", name: "..."}` return a 400 error on Claude Fable 5.2. Keep `tool_choice` at `auto`, give an instruction that names the tool, and validate the output or tool input in the bot's own code before saving a report.